An auction house's configuration for Claude in Slack carries 230 plugins. Having heard of a cap at 200, the developer fears that pruning gradually is impossible and that the first write must cut 30 at once.

Gradual pruning works. In the Claude Tag API (beta, Claude Enterprise only), a Claude Tag Bundle's plugins are in `plugin_ids`, and Update Bundle Plugins replaces that list. The `400` `plugin_limit_exceeded` error applies only when a request adds a plugin, one that the Bundle doesn't already hold, and contains more than 200 distinct IDs. Sending the 230 back unchanged, or shortened to 220, doesn't trigger it.

Adding is where the cap applies: 220 existing IDs plus one new ID fails, whereas 199 plus one is within the limit. The update removes every plugin left out, and removed plugins can't always be added back, so the developer should read the current list before each cut.